**Code review: a Python cost and capacity estimator for Claude models**

```python
CACHE_READ_RATIO = 0.10      # share of base input price
WORDS_PER_MTOK = 750_000
INPUT_PRICE = {"Haiku 4.5": 1, "Sonnet 5.6": 2, "Opus 5.6": 4, "Fable 5.2": 8}
```

**`INPUT_PRICE` is correct.** The values are dollars per million tokens (MTok). Add output prices too: $5 for Claude Haiku 4.5, $10 for Claude Sonnet 5.6, $20 for Claude Opus 5.6 and $40 for Claude Fable 5.2.

**`CACHE_READ_RATIO` must be per model.** A prompt cache read is 10% of base input on Haiku 4.5, which gives $0.10 / MTok. The share drops to 5% on Opus 5.6, Opus 5.5, Sonnet 5.6 and Sonnet 5.5, and to 2.5% on Fable 5.2, Fable 5.1, Mythos 5.2 and Mythos 5.1. The constant overstates three of the four entries.

**Cache writes are missing.** On Haiku 4.5, a 5-minute write is $1.25 / MTok and a 1-hour write is $2 / MTok.

**`WORDS_PER_MTOK` fits only older models.** About 750k words per 1M tokens applies to models before the current tokenizer. That tokenizer, introduced with Claude Opus 4.7, yields roughly 555k words, or 2.5M Unicode characters.

**Thinking differs across the entries.** Fable 5.2, Opus 5.6 and Sonnet 5.6 share 1M context, 128K max output and always-on adaptive thinking, in which the model decides how much to think, steered by effort. Default effort on the Claude API is `high` for Fable 5.2 (reliable knowledge cutoff June 2026) and `medium` for the other two (October 2026).